**Our security scanner usually answers in under a second. Should I just max out the Inference hooks timeout to be safe?**

No. Set **Prompt verdict timeout (ms)** to the lowest value that your AI security server can reliably meet. Inference hooks, available only to Claude Enterprise organizations, hold each prompt until that server returns an allow or deny verdict, and this setting limits the wait. It accepts 1 to 10,000ms and defaults to 5,000ms.

Measure the entire exchange when you choose a number, because the budget covers all of it. A verdict that arrives late counts as an unreachable server. You'll find the field under the **Check prompts and tool calls** switch, or under **Failure handling** if your settings page doesn't show that switch.